# Decision Guide: When Infor M3 Lacks an Input in Claude for Manufacturing

Some inputs that the Claude for Manufacturing plugin's skills use cannot be had from Infor M3, one of the two ERP (enterprise resource planning) systems its ERP connector covers. The instruction is the same in every case: for that single input, take the fallback the skill already uses when no ERP is connected, state in the output which input fell back and why, and go on drawing all other ERP inputs from M3.

**Is standard cost needed?** `MMS200MI_GetItmPrice` is not called. Take the last purchase price from `PPS200MI_LstLine` first, then an export or a supplied cost. Label the figure with its source, and never enter zero.

**Is quote history needed?** `OIS100MI_SearchQuotation` is not called, so prior quotes come from documents only.

**Are customer order lines needed?** `OIS100MI_SearchLine_LimitedOutput` is not called either. Get the lines from delivery lines (`MWS411MI_LstDelLnByOrd`) and from the material plan.

**Is the part revision needed?** The M3 item record does not hold it. Check `### ERP scope` in the plant's profile, which says whether it lives in an item-ID suffix or on the drawing.

**Are routings or BOMs (bills of materials) needed?** The M3 server does not expose them. Use the routing or BOM export, just as for a NetSuite account that has no routings licensed.

**Are customer or supplier contacts needed?** They are missing from the search output, so find them in documents or ask for them.

**Did an M3 tool call return an error?** Tell the user and fall back to a file export.